# Briefing: credentials and signatures in a Zoom Scribe integration

**Subject.** This briefing covers three places where secrets or signatures appear in a Zoom Scribe integration, as described by the Samples Validation reference in the Zoom plugin for Claude. The reference bases these points on Zoom's official scribe-quickstart repository.

**Calling Zoom.** The quickstart uses two credential names:

```
ZOOM_API_KEY
ZOOM_API_SECRET
```

The validation notes a practical pattern from the sample: write one `generateJWT()` helper, where JWT stands for JSON Web Token, and inject the bearer token per request.

**Reaching AWS in batch mode.** It is common for batch mode to place AWS credentials inside request payloads. In the sample, those credentials are injected from the environment. The validation lists this among its caveats and says production pipelines may prefer pre-signed URLs or short-lived STS credentials only. The wording is "may prefer", so it is offered as a consideration for production and not as a requirement.

**Receiving webhooks.** A webhook is a request that Zoom sends to your server, and verification is the check your server runs on it. The quickstart confirms the elements of that check:

- Headers: `x-zm-signature` and `x-zm-request-timestamp`
- Algorithm: HMAC-SHA256
- Prefix: `sha256=`

Of the three areas, AWS credential handling is the one that the validation raises as a caveat. It reports the credential names and the webhook scheme as confirmed by the quickstart, and the single token helper as a useful implementation detail.